# Post-incident review: valid JSON with wrong invoice totals from Claude Sonnet 5.5

This review describes an illustrative incident.

**What happened.** A bookkeeping job sent invoices to Claude Sonnet 5.5 through the Claude API and asked for the sum of the line items. It used structured outputs, so each response's text was JSON matching the job's schema and no parsing step was needed. Every record passed validation, yet some totals were wrong.

**Configuration.** The requests had no tools, ran at `medium` effort, and set `thinking: {"type": "between_tools"}`, which turns off up-front thinking.

**Why the totals were wrong.** Structured outputs leave room for nothing but JSON in the response text. Thinking is then the only place where Claude Sonnet 5.5 can add up figures, and the model can be less accurate on such tasks when it skips that step. In a request without tools, `between_tools` means it answers without thinking first.

**First fix, which failed.** The team appended this line to the system prompt:

```text
Think the problem through before you answer.
```

The line has no effect under `between_tools` when a request has no tools.

**Second fix, which was incomplete.** The job moved to adaptive thinking with the line removed. On tasks such as totaling figures, applying a rule or ranking items, Claude Sonnet 5.5 often still produces a JSON answer without thinking, particularly at `low` and `medium` effort.

**Final configuration.** The job kept structured outputs and adaptive thinking, restored the line at the end of the system prompt, and raised effort to `high`. With adaptive thinking the line makes the model think first more often. At `high` it brings accuracy close to `xhigh` for modestly more output tokens. At `medium` it would have helped too, without reaching the `high` level and with a larger token increase.